**Q: Am I remembering correctly that the command-development skill first shipped in January 2025 with ten example commands?**

You are. The version history of the command-development skill in Anthropic's plugin-dev toolkit dates v0.1.0 to 2025-01-15 and calls it the initial release. That version of the skill, which gives guidance on writing Claude Code slash commands, included:

- Basic command fundamentals
- A frontmatter field reference
- 10 simple command examples

The v0.1.0 entry also described the skill as "Ready for plugin-specific pattern additions". Frontmatter here means the YAML fields at the top of a command's Markdown file, such as `description` and `argument-hint`.